File checks in Inference hooks (beta, Claude Enterprise) extend to some content saved to claude.ai projects. They cover project documents that a member saves. They also cover project documents written by Claude Code or Cowork on a member's computer while it's signed in with the member's account. Files such as spreadsheets that Claude saves to a project from the environment where it runs code are covered too, but project documents that Claude writes there are not included.